# Worked example: adding the GitLab webhook by hand for a Claude plugin marketplace

Priya is an Owner on a Claude Team plan. She syncs her organization's plugin marketplace from gitlab.com, a beta capability, using a legacy access token with only the `read_api` scope. She leaves Sync automatically on, so each push to the project's default branch should trigger a sync through a webhook on the GitLab project.

Claude creates that webhook itself only when the token can manage webhooks. That takes the Maintainer role on the marketplace project plus either the `api` scope (legacy token) or the Webhook: Create and Delete permission (fine-grained token). Priya's token falls short, so Claude displays "Finish webhook setup in GitLab" with a Webhook URL and a token. The token appears only once, so she keeps the message open while she works.

In the GitLab project she opens Settings > Webhooks and adds a webhook with that URL. Her message shows a Signing token, the type used for gitlab.com and self-managed versions 19.1 or later. She selects "Generate signing token" in GitLab and overwrites the generated value with Claude's. Had the message shown a Secret token, she would have pasted it into GitLab's Secret token field. She enables Push events, saves, and runs the optional Test > Push events check, which reports HTTP 200.

Suppose she had closed the message too early. She would then open "Configure webhook" from the marketplace's menu, click "Remove webhook," and click "Enable webhook" to receive a fresh token. The earlier token stops working at that point.

Sync automatically can be switched off or on later from the marketplace's menu, and switching it on sets up the webhook the same way.